# Starting out with Claude Code

Claude Code is an AI coding agent that reads a codebase, edits files and runs commands. A new user benefits from understanding how it is arranged before picking up its habits.

The program runs on the developer's machine, and it talks directly to Anthropic's API without passing through third-party servers. For customers on the Enterprise plan, neither code nor prompts are used by Anthropic to train its models.

Control rests on permissions. Claude Code is built to be permission-first, which means that editing a file, running a shell command and making an external call are all gated by the user's approval. Optional OS-level sandboxing is available for shell commands.

Two habits are recommended for the first week. The first is to run `/init` early, which has Claude read the project. The reason for doing it soon is that context compounds.

```
cd <your-repo>
claude
```

With the session open, type:

```
/init
```

The second habit is to begin in plan mode whenever a task touches multiple files. Plan mode is the permission mode in which Claude proposes a change and the user approves it before anything is modified. A request can name it directly: "refactor [module] to [goal] — use plan mode so I can review first".

Beginners rarely know every command or remember every path, and the prompt helps with both. Typing `/` and pausing displays the complete list of commands. Typing `@` and then pressing Tab autocompletes file paths.